**Can a Claude Tag credential that hasn't been approved yet be edited through the API?**

It can't. The Claude Tag API (beta, Claude Enterprise organizations only) treats a Bundle credential as read-only when Claude can't use it because it's waiting for approval. The same applies when Claude can't use it because it isn't enabled in claude.ai. In both situations the credential's `read_only` field is `true`.

Read-only means that the API returns the credential when you read it, but answers an update or delete with `400` and the code `credential_read_only`. When a credential looks ordinary yet refuses changes, check its approval and enabled state in claude.ai, which is also where people change or delete it.